`meeting:write` and `meeting:write:admin`, two classic Zoom OAuth scopes, are associated with APIs for live meetings. These include Use in-meeting controls, Update a live meeting message, Delete a live meeting message, Update a livestream, Update livestream status, Add a meeting app, Delete a meeting app and Update participant Real-Time Media Streams (RTMS) app status. The Zoom plugin for Claude lists all of them under both scopes in its classic scopes reference, where `meeting:write` reads "View and manage your meetings" and `meeting:write:admin` reads "View and manage all user meetings".